**Q: If I send `claude-haiku-4-5` to the Claude API, I get bumped up to the newest Haiku automatically, don't I? It has no date in it.**

No. `claude-haiku-4-5` is a convenience alias for Claude Haiku 4.5, and it resolves to that model's pinned snapshot:

```
claude-haiku-4-5  ->  claude-haiku-4-5-20251001
```

On the Claude API, either string gets you Claude Haiku 4.5. The dated one names the snapshot directly, and the undated one is a shorter way to reach it.

The current Haiku model is Claude Haiku 5.5, a separate model, while Claude Haiku 4.5 is legacy. Moving to Claude Haiku 5.5 is a migration, described at https://platform.claude.com/docs/en/models/haiku-5-5/migration-guide. Aliases and snapshots in general are explained at https://platform.claude.com/docs/en/about-claude/models/model-ids-and-versions.